"Tell me if it's internal or external (check the attendee domains)" is one line of a prompt that readies you for tomorrow's meetings. Other lines can request recent email threads with the same attendees, a flag and a fix whenever an in-person meeting has no room or a remote meeting has no video link, and a list of docs or emails to read before external meetings. Give this prompt to Claude in Chrome, the browser extension, with Google Calendar and Gmail open and logged in.